When a business plan generator for food truck owners pauses partway, its developer wants to email the customer a "Finish my plan" link, with whatever is needed to continue packed into the URL. Customers might click in ten minutes or next month.

The thing that continues the turn is the token from Resumable Messages, a Claude API beta with the header `resumption-2026-10-08`. It arrives in `stop_details.resumption`, and in a stream it comes in the `message_delta` event:

```json
{"type": "available", "token": "Er0BCkYIBxgC..."}
```

That token has a lifetime and a size, and both belong to the feature's request limits. Each affects this design. The lifetime decides how long the emailed link can work, and the size decides whether a URL can carry the token. The developer checks both limits first and can't infer the length from a shortened sample like the one above.